An operations manager at a fintech startup already receives invoices from Anthropic for the company's use of the Claude Platform. Now the engineers want to adopt Niteshift, a cloud agent platform powered by Claude, and she asks whether Anthropic can also bill the Claude usage inside that tool.

It can, through Niteshift's linked billing, which is in beta. Linked billing connects a company's Claude Platform organization to Niteshift so that Anthropic bills for the Claude usage that happens there. One condition applies: Anthropic must bill the Claude Platform organization directly. Her company meets it, since its invoices come from Anthropic, so the team can link its organization in Niteshift. Once linked, the Claude usage in Niteshift is billed by Anthropic. The manager should note the beta status when she records the arrangement.